A web developer for a theater company's administrative office wants Claude engagement numbers in a board report. The office runs Claude Enterprise, and she cannot set up programmatic access from her own account.

Only the primary owner of a Claude Enterprise organization can turn on the Analytics API and create Analytics API keys, the credentials for the Claude Enterprise Analytics API. She sends the owner these steps:

1. Open the API settings page in claude.ai at https://claude.ai/admin-settings/api-access (**API** under **Organization settings**).
2. Turn on the **Analytics API** toggle.
3. In the **Keys** section, click **Create key**.
4. Name the key and select the `read:analytics` scope.
5. Click **Create**.
6. Copy the displayed secret and store it in the organization's secrets manager.

Her reporting script can then read the secret from there.